**How to move a Zoom JWT app to Server-to-Server OAuth**

Zoom JWT apps are deprecated, according to the authentication guide shipped with the partner-built Zoom plugin in Anthropic's knowledge-work-plugins GitHub repository. The guide names Server-to-Server OAuth as the destination for these integrations. It describes that method as meant for backend services that need no user interaction, and it lays out the move in five steps.

1. **Create a new Server-to-Server OAuth app.** In the Zoom App Marketplace, this means clicking Develop, then Build App, and selecting Server-to-Server OAuth. The app provides an Account ID, a Client ID and a Client Secret.
2. **Request the same scopes.** Scopes are the permissions an app holds, such as `meeting:read` or `user:read`, and the new app asks for the ones the old integration used.
3. **Update the code to use the OAuth token endpoint.** For Server-to-Server OAuth the guide posts to `https://zoom.us/oauth/token` with `grant_type=account_credentials`.
4. **Test thoroughly.**
5. **Delete the JWT app.** Removal is the final step, placed after testing.

Step 3 changes where the token comes from. Under the deprecated approach, the application signed its own token using an API secret. After migration, it fetches a Server-to-Server OAuth token and awaits the result. The guide shows both lines side by side:

```javascript
// OLD (JWT - Deprecated)
const token = jwt.sign(payload, apiSecret);

// NEW (Server-to-Server OAuth)
const token = await getServerToServerToken();
```

The variable is still called `token`, but `jwt.sign(payload, apiSecret)` is gone and `getServerToServerToken()` takes its place. Token lifetime differs as well: the guide lists a custom lifetime for JWT and one hour for Server-to-Server OAuth.